**Q: Beginner here. What is the "advisor" pattern with Claude, and when is it worth paying for?**

In the advisor pattern, a cheaper model called the executor runs the agent loop and consults a frontier Claude model when it hits a hard decision. It pays under two conditions: the capability gap between the two models is wide, and the executor actually consults.

Before building it, benchmark the simpler options. Sweep the executor's effort levels against your eval, and price the stronger model running alone. The reason is Anthropic's coding benchmark, where the flagship pairing landed about on the executor model's own effort curve. In other words, the advisor bought roughly what raising the executor's effort would have bought. Adding an advisor is an architecture change, so validate it as one.